**Q: I'm new to this. If I hook an AI assistant up to the Drafts app on my Mac using the Drafts plugin from the Claude marketplace, what does it use to find my notes, write new ones or change them?**

A: The plugin is a Model Context Protocol (MCP) server, and it gives the assistant named tools for those jobs. Retrieval is covered by `drafts_get_current`, `drafts_get_drafts` and `drafts_get_draft`; the last two are separate tools whose names differ only by the final "s". Creating a draft uses `drafts_create_draft`, and updating one uses `drafts_update_draft`. Searching has its own tool, `drafts_search`, and opening a draft is handled by `drafts_open`. The server interacts with the macOS Drafts app through AppleScript.